A bookkeeper tries to attach an old spreadsheet from the company archive to a conversation in the Claude Office add-in, and it is refused. The file ends in `.xls`, and her company's `access_policies` setting, the add-in's list of allow and deny statements, contains a rule about attachments.

When any statement targets `uploaded_file`, the resource type for attached files, the add-in fails closed on sensitivity labels it can't read: it refuses the attachment instead of letting it through. This applies to Purview-encrypted packages and to legacy `.xls`, `.ppt` and `.doc` files. The rule doesn't have to name her file's label; a single `uploaded_file` statement is enough to trigger the refusal.

To upload the archive workbook, she has to convert it out of the legacy format first.